`amazon-bedrock-invocationMetrics` is a frame that can appear in streams from Bedrock, and its event type is one the `anthropic` Python SDK does not know. In 1.x, the SDK skips unknown event types when streaming from Bedrock, where 0.x yielded them to the caller. This frame is the only known case affected, so it no longer shows up when code iterates over a Bedrock stream on 1.x.